An OAuth app whose status is **Testing**, or one that only your organization can use, usually isn't ready for a request to enable sign-up from your connector (beta). The first kind needs publishing for review; the second needs opening to other people. Proceed once the Claude Console shows **Active** and the **Who can link** setting says **Any Claude user**. Nothing else should be under review either, including a previous connector request. With those conditions met, you ask Anthropic for the connector review.